**`claude plugin install` and `--config`**

`claude plugin install`, run in the shell, installs a Claude Code plugin without starting a session. It doesn't prompt for the options the plugin declares under `userConfig`. It does save any values passed as `--config KEY=VALUE`, with one flag per option:

```shell
claude plugin install my-plugin@my-marketplace --config api_url=https://example.com
```

In this example the value `https://example.com` is saved for the `api_url` option.